Late on a Friday, an Owner of a Claude Enterprise organization kicks off an analysis of the legal operations team's Claude usage. It will usually take a few hours to generate, the team lead wants to read it that evening, and the Owner has set an alarm to log back in and grant access.

The alarm is unnecessary, because Claude smart reports can be pre-shared. He can choose who to share the report with while creating it, or add people while it is still generating. Those people can open the report as soon as it's ready, without the admin having to set up sharing again.

The usual sharing rules apply. The report opens only through the sharing link, and only the people it's shared with, plus admins who can already view reports, can open that link.